The general counsel of a furniture maker prefers caution in disputes and wants any suggested next step on a copycat chair to respect that, and to name the person who signs off on letters. In the ip-legal plugin of Anthropic's claude-for-legal repository, the `infringement-triage` skill handles this through the practice profile, the configuration file at `~/.claude/plugins/config/claude-for-legal/ip-legal/CLAUDE.md`.

Its `## Enforcement posture` heading records whether the practice is aggressive, measured or conservative. The skill says the triage should end with a routing suggestion consistent with that posture and with the named approver for the relevant letter type. A conservative entry thus shapes the closing suggestion for this counsel.

A second entry governs the legal test. The "registered in / enforce where" item under `## IP practice profile` determines which circuit or jurisdiction test applies by default.